**What the extra schema work buys on Amazon Bedrock**

Writing detailed schemas and handling tool responses is added work for a developer extracting data with Claude on Amazon Bedrock, and that complexity is the main cost to weigh. In return, the output's structure is guaranteed to follow the schema, the schema provides built-in validation, and the code can do without message pre-fills and stop sequences. Results are also more dependable than those of prompt-based extraction. The method that makes this trade is tool-based structured output, where extracted data arrives as tool call arguments.